`link_peaks_to_genes` is a sketched function in the MultiVI reference of the bio-research plugin's scvi-tools skill. It takes a trained MULTIVI model and a MuData object, plus `distance_threshold`, the maximum distance in base pairs for linking a peak to a gene, which defaults to 100,000. It is meant to return a DataFrame of peak-gene links, but the correlation step is not implemented and requires genomic coordinates.

```python
def link_peaks_to_genes(model, mdata, distance_threshold=100000):
    rna_imputed = model.get_normalized_expression()
    atac_imputed = model.get_accessibility_estimates()

    # ... (requires genomic coordinates)

    return peak_gene_links
```